**`allowed_domains` and `blocked_domains` in Claude Managed Agents**

`allowed_domains` and `blocked_domains` are parameters in Claude Managed Agents that determine what an agent reads on the web. The first names domains the agent is allowed to read, and the second names domains that are blocked. A developer sets one or the other on the agent's `web_search` and `web_fetch` tools. The code example in Anthropic's changelog entry of August 19, 2026 pairs them this way: `allowed_domains` on `web_search`, and `blocked_domains` on `web_fetch`.